An alert lands in Slack while Kenji, a backend developer, is halfway through a deploy review. He can't drop everything yet, but he wants some groundwork done by the time he turns to it.

Claude Tag can give a first pass at diagnosing a single alert. Kenji replies in the thread where the alert landed:

```text
@Claude investigate this alert: when it started, what changed around then, and what you'd look at first. Post findings here.
```

The prompt names what diagnosis means in this case and where the result belongs. Claude investigates the alert, posts progress in the thread, and leaves its findings there too. This works when the channel has a Monitoring connection, such as Datadog, Sentry or PagerDuty, through which Claude reads dashboards and alert state.